`user_id` is the only path parameter of the Claude API's beta Update User endpoint, `POST /v1/organizations/users/{user_id}`. It is a string holding the ID of the User whose organization role is being changed. In a shell command the value can come from a variable, as in this URL:

```
https://api.anthropic.com/v1/organizations/users/$USER_ID
```